**Security review question: in self-hosted Claude Managed Agents sandboxes, the NetworkPolicy blocks agent-run commands from reaching the dispatcher, correct?**

That is not correct. A Kubernetes NetworkPolicy selects whole pods, and a sandbox pod contains both the `fetch` container, which retrieves the session's work secret, and the `worker` container, where the agent's commands run. Since `fetch` can connect to the port of the `cma-dispatcher` pod, a command the agent runs in `worker` can connect to it too.

Credentials provide the protection. The dispatcher releases a work secret only to a request carrying the service-account token (upstream Agent Sandbox controller) or the nonce, a random value made for one sandbox (GKE add-on). The `worker` container holds neither.